**performance-optimization.md, an example Claude Code command**

`performance-optimization.md` is a sample custom slash command file in Anthropic's November 25, 2025 article on CLAUDE.md files. A custom slash command is a saved prompt stored as a markdown file in `.claude/commands/`. This one has Claude review code in seven areas: database and data access, algorithm efficiency, memory management, async and concurrency, network and I/O, frontend performance, and caching. The code under review arrives through the `$ARGUMENTS` placeholder, which closes the file:

````markdown
**Code to review:**
```
$ARGUMENTS
```
````